An organization may find itself paying for a private Slack message to Claude when the sender has never connected a Claude account. Such a one-to-one DM can bill to the organization, and this arrangement lasts for a limited time only. The rule belongs to Claude Tag, Anthropic's Slack product for Team and Enterprise plans, where DMs from members with connected accounts bill to their own seats.